**`stop_details` after a refusal: `requires_action` compared with `end_turn`**

`stop_details` on an idle event reports a refusal in Claude Managed Agents (beta) sessions with async tools. The field is `stopDetails` in Java and PHP and `StopDetails` in C# and Go.

| Idle event | Reports the refusal |
| --- | --- |
| `requires_action` | Even with no category or explanation |
| `end_turn` | Only if the refusal gave a category or an explanation |

The same refusal can reappear on later idle events until the next model request, so a repeat isn't a new refusal.